ELISA and immunoassay results can be converted to Allotrope format with four native parsers from the allotropy library. A .txt file may come from Molecular Devices SoftMax Pro (Vendor enum `MOLDEV_SOFTMAX_PRO`), MSD Discovery Workbench (`MSD_WORKBENCH`) or BMG MARS (`BMG_MARS`), and BMG MARS is listed with .csv as well. MSD Methodical Mind (`METHODICAL_MIND`) is the .xlsx entry. SoftMax Pro and BMG MARS double as plate reader entries in the same list, which is kept by the instrument-data-to-allotrope skill of Anthropic's Bio-Research plugin.